# The life of one `slab/` object

Following a single object shows how deletion works in an Amazon S3 bucket used as customer-owned storage for Enterprise Frontier Safeguards (EFS), a beta feature.

**Waiting.** Anthropic writes the object under the `slab/` prefix. On Claude Platform, Anthropic deletes it through one of the bucket's IAM roles, the maintenance role, and does so only after everything inside the object is past its retention period.

**Marked.** The bucket keeps versions, so the maintenance role's delete only places a delete marker. The old version stays.

**Gone.** At least 3 days later, the bucket's lifecycle rules permanently delete the old version, and they then remove the marker. Nothing else can take this step under `slab/`. A bucket policy statement named `NobodyHardDeletesSlabVersions` denies `s3:DeleteObjectVersion` there to every person and role, including Anthropic's. The guarantee lasts while versioning is on and the statement remains in the policy. Anthropic's roles can't loosen it, since they can't change the bucket policy, versioning, or the lifecycle rules.

**Missed.** Some objects never reach the second stage. Anthropic goes through each day's `slab/` objects looking for ones to delete, but only for a limited number of days. An object still undeleted after that stays, because the setup files contain no lifecycle rule for it. Objects under `slab-manifest/` have no such rule either, and Anthropic's software never deletes them, so they accumulate.

A Google Cloud Storage bucket follows a different path. There, the bucket's own lifecycle rules delete each object of Sealed Safety Data after it's 28 days old, and you must not change those rules.